`allowManagedPermissionRulesOnly` is a Claude Code key that governs permission rules. It has a similar name to the MCP setting but doesn't enforce the MCP server allowlist, `allowedMcpServers`. With only this key set, users can still broaden the allowlist from their own settings files. Restricting the allowlist to managed settings takes a different key, `allowManagedMcpServersOnly: true`, placed with the allowlist in a managed settings source.